A team runs a pool of workers for one-off spreadsheet conversions that never need to remember anything, so they want memory handling turned off. A colleague copies that configuration to a sales assistant, which then talks about saved notes it cannot find.

In self-hosted Claude Managed Agents (beta), the off switch is the sync interval option of `EnvironmentWorker`. Python disables memory support with `memory_sync_interval=None`, TypeScript with `memorySyncIntervalMs: null`, and Go with a `MemorySyncInterval` of `-1`.

This suits the conversion pool, whose sessions attach no memory stores, and only workers like it. A disabled worker does not download stores and does not sync them. A session that has stores attached runs without them, while its system prompt goes on describing them to the agent. The sales assistant's worker needs memory enabled again, with an interval of at least 5 seconds or the 15-second default.